**What is the Denodo MCP Connector? I came across it while browsing Claude extensions.**

The Denodo MCP Connector is an extension listed in the Claude marketplace. Its job is to connect Claude Desktop to a Denodo Virtual DataPort database via MCP, which enables AI-powered querying of Denodo Virtual DataPort databases from Claude Desktop. The link runs through a Denodo MCP Server: the extension connects Claude Desktop to that server, which has to be running and accessible. Once connected, the extension exposes tools for working with the database, among them get_database_schema, get_view_names and run_vql_query.